`"type": "file"` and `"type": "text"` are the two forms that a rubric takes on the `user.define_outcome` event in Claude Managed Agents (beta). A rubric is the markdown document of criteria that an outcome is scored against. The file form refers to a document uploaded through the Files API and allows reuse across sessions. The text form carries the markdown inline. In Python:

```python
# uploaded through the Files API
{"type": "file", "file_id": rubric.id}

# inline markdown
{"type": "text", "content": RUBRIC}
```